**Self-test: upgrade behavior of the Anthropic C# SDK**

These questions cover the `Anthropic` NuGet package, which .NET applications use to call the Claude API.

**1. A class in the SDK is marked public. Is it therefore protected from breaking changes until the next major version?**

No. Some library internals are technically public but were not intended or documented for external use. A minor version may change them in a backward-incompatible way, so an application that depends on them can break on a minor upgrade.

**2. Is that the only kind of incompatible change a minor version may carry?**

There is a second kind. A change that isn't expected to impact the vast majority of users in practice may also be released as a minor version.

**3. Given those two exceptions to SemVer (Semantic Versioning, the convention that reserves breaking changes for major versions), should upgrades be expected to go badly?**

They should not. The SDK generally follows SemVer, and backward compatibility is taken seriously so that you can rely on a smooth upgrade experience. The two exceptions are narrow: one concerns undocumented internals, and the other concerns changes unlikely to reach most users.

**4. A teammate says, "We are on a major version below 13, and we'll pick up API version `2026-10-21` with the next minor update." Is that right?**

It is wrong. The SDK's API version follows its major version, and 13.0.0 was the first version to use `2026-10-21`. The application has to upgrade to 13.0.0 to move to that API version.